Route plans for a moving company's spring jobs sit in agent conversations that dispatchers last opened several days ago. The developer is about to undo an upgrade and hasn't yet learned whether the previous version will simply start or the database backup will be needed. She wonders whether those plans are safe either way.

The risk in self-hosted Claude Managed Agents is idle cleanup, which deletes a session's `/workspace` files once the session has been idle for a set time. It can remove files that are still needed in two cases: on release 0.17.x or earlier, and after any restore.

She should turn it off whichever method she uses, redeploying the old release or restoring a backup, because a redeploy can end in a restore. A `0` for `dispatcher.retentionDays` (Kubernetes) or `CMA_SANDBOX_WORKSPACE_KEEP` (Docker Compose) in both releases' files does it.